**Deciding on a spend limit increase request in Rust**

Turning down a spend limit increase request with anthropic-sdk-rust, Anthropic's Rust SDK, means a `POST` to `/v1/organizations/spend_limit_increase_requests/{spend_limit_increase_request_id}/deny`, which gives back `BetaSpendLimitIncreaseRequest`; the method is `deny(IncreaseRequestDenyParams)`. Granting one means a `POST` to the same path ending in `/approve`, which gives back a different type, `IncreaseRequestApproveResponse`; the method is `approve(IncreaseRequestApproveParams)`. Each is found on the beta resource `client.beta().organization().spend_limits().increase_requests()`.

```rust
// d: IncreaseRequestDenyParams, a: IncreaseRequestApproveParams
let denied = client.beta().organization().spend_limits().increase_requests().deny(d).await;
let granted = client.beta().organization().spend_limits().increase_requests().approve(a).await;
```